Diego's agent at a construction firm connects to an outside tool server using a stored sign-in, and he suspects that the sign-in is no longer good. His workaround has been to start a whole conversation just to see whether the connection fails.

The Anthropic TypeScript SDK has a direct check in beta Managed Agents. For an MCP OAuth credential kept in a vault, that is, an OAuth credential for MCP (Model Context Protocol), `mcpOAuthValidate` validates it. The first argument is the credential's ID, not the vault's:

```ts
client.beta.vaults.credentials.mcpOAuthValidate(credentialID, { ...params });
// POST /v1/vaults/{vault_id}/credentials/{credential_id}/mcp_oauth_validate
// returns BetaManagedAgentsCredentialValidation
```

The request is a POST, and the result is a `BetaManagedAgentsCredentialValidation` rather than the credential object. Spelling matters in both places: the method is `mcpOAuthValidate`, with a capital O and A, and the URL segment is `mcp_oauth_validate`.